The Download Code Artifact Content endpoint of the Compliance API can be called with the curl command below, which streams an Artifact's current content as the response body. `$ARTIFACT_ID` holds the Artifact's tagged ID, the `anthropic-version` header is set to `2026-10-21`, and `$ANTHROPIC_COMPLIANCE_API_KEY` is sent as a Bearer token in `Authorization`. A Claude Doc or Claude Sheet additionally needs `multi_file_format=zip` in the query string.

```bash
curl https://api.anthropic.com/v1/compliance/apps/code/artifacts/$ARTIFACT_ID/content \
    -H 'anthropic-version: 2026-10-21' \
    -H "Authorization: Bearer $ANTHROPIC_COMPLIANCE_API_KEY"
```